**Q: I always figured Claude Tag only sees a channel message when somebody tags it. Is that how it works?**

Not under the default. With **Respond automatically**, the default option of a channel's **How Claude participates** setting, Claude Tag reads both top-level messages and thread replies in a channel it belongs to, whether anyone tagged it or not. It can also stop reading the channel.

For each message, Claude decides what to do from three things: the channel's recent messages, the channel's memory, and any instructions that your admin has set or that a channel member has asked it to remember. Reading a message doesn't mean answering it. The usual outcome is that Claude does nothing with it.